# Compatibility reference: models and platforms for the computer use tool

Claude's computer use tool provides desktop control through screenshots, mouse and keyboard. Whether a request works depends on the model, the tool version and the platform.

## Models with computer use support in some tool version

| Family | Model IDs |
|---|---|
| Fable | `claude-fable-5-2`, `claude-fable-5-1`, `claude-fable-5` |
| Mythos | `claude-mythos-5-2`, `claude-mythos-5-1`, `claude-mythos-5` |
| Opus | `claude-opus-5-6`, `claude-opus-5-5`, `claude-opus-5`, `claude-opus-4-8`, `claude-opus-4-7`, `claude-opus-4-6`, `claude-opus-4-5-20251101` |
| Sonnet | `claude-sonnet-5-6`, `claude-sonnet-5-5`, `claude-sonnet-5`, `claude-sonnet-4-6` |
| Haiku | `claude-haiku-5-5`, `claude-haiku-4-5-20251001` |

A place in this table does not mean that a model accepts every version of the tool. Two restrictions point in opposite directions:

- **Toolset only.** Some models take nothing but `computer_toolset_20260801`. Claude Opus 5.5 on the Claude API is one example, and it answers a request that declares an earlier version with a 400 error.
- **`computer_20251124` only.** Claude Opus 4.7, Claude Opus 4.6, Claude Sonnet 4.6 and Claude Opus 4.5 reach computer use through that version alone, and that version requires a beta header.

An application that sends some tasks to Claude Opus 5.5 on the Claude API and others to Claude Sonnet 4.6 therefore cannot share one tool declaration between them. It has to pick the tool version according to the model.

## Platforms

Computer use has stable status on each of these:

- Claude API
- Amazon Bedrock, and Amazon Bedrock (bedrock-runtime)
- Claude Platform on AWS
- Claude Models on Google Cloud, in the Anthropic managed and the Google managed form
- Microsoft Foundry

Stable status describes the tool on the platform. The per-model version restrictions above are a separate check, and the beta header requirement for `computer_20251124` still holds.